Priya leads a small team that wants to add an optional capability to the Model Context Protocol (MCP). She went looking for a detailed rulebook covering how add-ons depend on each other or get bundled together, and found none.

The mechanism she needs is an MCP extension, an optional addition to the specification defined by SEP-2133 (Extensions), a Final Standards Track proposal created 2025-01-21. The gaps are deliberate, because the design follows three principles. It starts simple, giving people a structured way to build and propose extensions. It concentrates, for now, on clear governance more than implementation details. It refines the approach later, as experience with extensions grows.

Priya should therefore not expect SEP-2133 to specify schema advertising, dependencies or profiles, which may be added later. SEP-2133 is a historical record, so the current MCP specification holds the authoritative requirements.